**Memo to a platform lead: risks of holding customers' Claude tokens**

We are adopting per-customer OAuth access tokens from Linked billing on Claude Platform. Each token can bill one customer only. Four risks need an owner.

**Service maturity.** Claude Platform OAuth is a Beta Service, meaning prerelease software under our agreement with Anthropic (such as the Commercial Terms of Service) and the Service Specific Terms. Its endpoints, parameters and behavior may shift during the beta, and it might not be suitable for production use.

**Theft or loss of tokens.** Whoever holds an access token can charge that customer until the token expires. Access tokens, refresh tokens and their expiry times therefore go in a secret store that only the refreshing service can read. If a token leaks, we unlink the customer first and then link them again. If we merely lose a refresh token, linking again is the remedy.

**Charges landing on us.** For the `ant` CLI, we supply the customer's token through `ANTHROPIC_AUTH_TOKEN` for the command. When `ANTHROPIC_API_KEY` is also set, the CLI sends the key instead, and so does an SDK client that reads its token from `ANTHROPIC_AUTH_TOKEN`. Anthropic can then bill us. The key must be unset in every such environment.

**Concurrent refreshes.** Sending a used refresh token late ends the customer's connection. One service will own refreshing, running a single refresh at a time for each customer. Its replicas will share a lock covering the span from reading stored tokens to storing new ones, and the new refresh token gets saved before the new access token is used.